Days to weeks is how long registration takes on SAM.gov and several agency systems, and that delay can stop a grant or contract proposal that is otherwise complete. No other compliance item ends as many finished proposals, according to Anthropic's Small Business plugin. The claim appears under compliance mechanics, the third of five checks in the go/no-go reference that the plugin's grant-rfp-writer skill uses to decide whether a bid is worth writing.